Knowing in advance which refused Claude Haiku 5.5 streams will continue on another model takes a lookup, because the SDK retries only a subset of them. Consider a team with two services that stream from Claude Haiku 5.5, each built on a different Claude SDK. The team checks one list per service, since the retried cases are given SDK by SDK. A refusal here means that a safety classifier stopped the response while it streamed, and the SDK's retry is named client-side fallback. Those per-SDK lists are in the Client-side fallback reference.